The `pptx` Agent Skill's output file is retrieved in the Anthropic Go SDK like any file from code execution. Skills need a code execution tool, and the result blocks of that tool list the generated files under `b.Content.Content`. Each `FileID` found there is passed to `client.Files.Download`, which returns an `*http.Response` holding the file. The same steps apply to files from other Agent Skills.

```go
case anthropic.BashCodeExecutionToolResultBlock:
    if b.Content.Type == "bash_code_execution_result" {
        for _, output := range b.Content.Content {
            file, err := client.Files.Download(ctx, output.FileID, anthropic.FileDownloadParams{})
            if err != nil {
                log.Fatal(err)
            }
            // copy file.Body to a local file, then close it
            file.Body.Close()
        }
    }
```